**Why Claude Code refuses a git email as a client's identity**

If Claude Code refuses to let your git email serve as a client's identity, the account email check is responsible. That refusal arrived on December 1, 2026, with version 2.1.334, which also made the check run for people working with an API key, with Bedrock, or with Google Cloud's Agent Platform. To stop the check, disable the Privacy plugin.